Four combinations exist between `claude-haiku-5-5` and `claude-sonnet-5`, and all are valid: either ID can be the executor doing the work while either ID is the advisor giving guidance. Thirteen further advisors suit both executors, namely Claude Sonnet 5.6 and 5.5, Claude Opus 5.6, 5.5, 5, 4.8 and 4.7, and Claude Mythos and Fable at 5.2, 5.1 and 5. Claude Opus 4.6 and Claude Sonnet 4.6 are excluded and cause a `400 invalid_request_error`. These are the Claude Haiku 5.5 and Claude Sonnet 5 pairings for the beta advisor tool on the Claude API.